A junior accountant sees that her company bought the same token in January, June and October, then sold some in November. She needs to know which purchase counts as the one sold.

In TRES Finance, that depends on the cost basis strategy. Each purchase forms a lot, and three of the six strategies explained by the tres-cost-basis skill, part of the TRES Finance plugin for Claude Code, treat those lots as follows.

FIFO, first-in, first-out, disposes of the earliest acquired lots first, so the January lot goes first. The skill describes FIFO as "The most common method." LIFO, last-in, first-out, disposes of the most recently acquired lots first, so the October lot goes first. AVG uses the weighted average cost across all lots.

Changing the strategy affects all future calculations and requires a recalculation, so the skill tells Claude always to confirm with the user before making the change.